# Postmortem: an eval headline that never moved

**Background.** In this illustrative case, a team evaluated a Claude-powered invoice extractor using the `/claude-api build-eval` file layout. Two metrics were tracked: `valid_json`, a format check, and `fields_correct`, the measure the team cared about. Both were declared with `kind: "binary"` under `metrics` in `.claude/hillclimb/<flow>/_state.json`, and every row of `results.jsonl` carried a `grade` dict filling both ids, such as `{"valid_json": 1.0, "fields_correct": 0.0}`. That pairing was correct: the declarations tell the report which columns to draw, and the dict supplies a value for each one.

**What happened.** Three prompt revisions in a row showed a perfect headline score, although the `fields_correct` column varied between them.

**Cause.** The report selects its headline metric by position. It takes the first `metrics` entry whose `kind` is `"binary"`, and falls back to the first entry when none is binary. `valid_json` was listed first and passed on every case. The Summary tab, the lite report, the trajectory file and `--verify` all track the headline metric, so all four reported the constant check.

**Contributing factor.** The labels were "Extraction: JSON parses" and "Extraction: fields match". The full viewer's legend has limited width and cuts long labels with an ellipsis, so the shared prefix made the two hard to tell apart.

**Fixes.**

1. `fields_correct` moved to the top of `metrics`, ahead of the format check.
2. The labels became "Fields correct" and "Valid JSON", both within the 14-character limit for a `label`.
3. The definition of a matching field, with its qualifiers and units, was written into `metrics.md` rather than squeezed into the label.